**"Delete all" under "Chat history" in Claude for M365**

"Delete all" is the control that users of the Claude for M365 add-ins use to clear their own saved conversations. It sits under "Chat history" in the add-in's settings. Selecting it removes every saved conversation for that user in the Office app where it is selected, then starts a new chat. In Claude for Outlook, the same control goes further and also deletes what Claude has learned about the user's writing.